A 404 from the Compliance API's remote transcript endpoint, `GET /v1/compliance/apps/sessions/remote/{session_id}/messages`, can be temporary for a Claude Enterprise caller. While a session is being provisioned there is no transcript to return, and the 404 lasts until provisioning finishes. Such a session is marked `pending`, one of the states alongside `active`, `paused`, `archived` and `failed`. A session that was deleted does not come back at all. The state of each returned session is reported in its `status` field.